A hookify rule is a file named `.claude/hookify.{rule-name}.local.md`. Its YAML frontmatter, the block between the `---` lines, holds the key fields: `name` is a unique identifier, `enabled` is true or false, `event` says when the rule applies, and `pattern` is the regex to match. Below the frontmatter comes a markdown message body, which Claude sees when the rule triggers.

```markdown
---
name: warn-dangerous-rm
enabled: true
event: bash
pattern: rm\s+-rf
---

⚠️ **Dangerous rm command detected!**

This command could delete important files. Please verify the path.
```